An infrastructure admin wants to be certain that Claude can never change anything in production while it investigates incidents. She has written "Investigation is read-only; never touch production." into the channel's rules and considers the job finished.

The sentence is a reasonable thing to put in Claude Tag's channel instructions, the rules a person writes for a channel. Claude reads them in every new thread, and they outrank Claude's memory. They remain guidance that Claude follows closely, though, and they are not a hard lock.

For anything that must never happen, Claude Tag calls for a setting or an access control rather than a sentence. The admin can keep the line in the instructions to describe Claude's job, but the actual guarantee about production should come from a setting or an access control.